A controller is asked for the shop's hourly overhead figure and suggests handling it like a password, hidden and never shown. The Claude for Manufacturing plugin takes a different view. Its config profile agrees that the labor rate, burden rate, margin rules and the downtime cost per hour derived from them are commercially sensitive, yet it stores them.

The reason lies in how each kind of value is used. A credential is used opaquely and never displayed. A burden rate has to be multiplied by hours and shown. The cost-basis sheet from the `quote-build` skill and the priced downtime from the `daily-production-report` skill both depend on reading the actual value, not on asking a person for it every run. Where rates may be kept and displayed is limited by three rules covering storage, audience and echo.